Update Deployment, a beta Claude API endpoint, can change the cron schedule of a Claude Managed Agents deployment with one curl call:

```bash
curl https://api.anthropic.com/v1/deployments/$DEPLOYMENT_ID \
    -H 'Content-Type: application/json' \
    -H 'anthropic-version: 2026-10-21' \
    -H 'anthropic-beta: managed-agents-2026-04-01' \
    -H "Authorization: Bearer $ANTHROPIC_API_KEY" \
    -d '{
          "schedule": {
            "expression": "0 9 * * 1-5",
            "timezone": "America/Los_Angeles",
            "type": "cron"
          }
        }'
```

The request's `schedule` has an `expression`, a `timezone` and the `type` `"cron"`. In the example 200 response, the schedule repeats those values and adds `last_run_at` and `upcoming_runs_at`.